**Q: I'd like my own product to behave somewhat like an AI code editor, but I want a say in how the model handles files. What should I use on the Claude API?**

The text editor tool fits that need. It lets you replicate much of the functionality of an AI-powered code editor inside your own application, with fine-grained control over how Claude interacts with your file system.

Claude can request to view files, directories or line ranges, replace text, insert text at specific lines and create new files. Only the tool's schema is built into Claude, so you write the functions that carry out those requests, and each file operation passes through your code. Expect much of an AI editor's functionality rather than all of it.